**The Employment Counsel Plugin: Scope and Design**

Anthropic's GitHub repository anthropics/claude-for-legal includes the Employment Counsel Plugin, identified as `employment-legal`. It supports the work of in-house employment lawyers in five areas: hiring review, termination review, policy drafting, handbook updates, and wage and hour Q&A that accounts for jurisdiction. The organizing idea is a jurisdictional footprint, meaning the set of places where the company has employees. The plugin learns this footprint at cold-start, its first-run setup, and from then on knows which states the company is in and what is different about each.

The plugin's README defines a division of labor. Every output is "a draft for attorney review — cited, flagged, and gated — not a legal conclusion." The plugin reads the documents, applies the team's playbook, finds the issues and drafts the memo. A lawyer then reviews, verifies and decides.

Three guardrails support that division, according to the README. First, each citation carries a tag for its origin, so the reviewer can tell which citations came from a research tool and which still need checking. Second, privilege markers are applied conservatively so that nothing is waived by accident. Third, consequential actions, namely filing, sending and executing, wait for explicit confirmation.

Citations matter here because the skills intentionally store no substantive legal rules. Salary thresholds, restrictive-covenant enforceability, final-pay timing, release consideration periods and country-specific employment frameworks are among the rules left out. Each jurisdiction-specific rule is researched and cited at the time of review. The session therefore needs access to the research tools the team relies on, such as web search, internal legal research integrations or team reference materials.